The rail yard's network accepts no incoming traffic from outside addresses, and the team that runs it won't make an exception for Anthropic's. That leaves a developer stuck on a dispatch helper. Wagon positions are served by a Model Context Protocol (MCP) server inside that network, and for now he copies them into prompts by hand.

MCP tunnels are the feature for this constraint. When you can't allow inbound traffic from Anthropic's IP addresses, a tunnel still gives Claude a path to the MCP server. Its connections start inside the network, so no inbound firewall rule is required. If the dispatch helper is built with the Messages API or Managed Agents, the developer requests access to the research preview on Claude Platform. If dispatchers will instead work in claude.ai, the organization asks its Anthropic account team for MCP tunnels in Claude Enterprise.